**I've been using Get Chat Project Usage to turn project IDs into names, but that isn't working for IDs beginning with `chan_`. What should I call?**

Call Get Project Usage. For a `chan_` ID in a report from the Usage and Cost Analytics API (beta, header `analytics-usage-cost-2026-08-24`), that's the endpoint to use in place of Get Chat Project Usage, and the name is in `project_name` (`projectName` in Java and PHP, `ProjectName` in C# and Go).

The field is `null` in three cases: the project is private, it was deleted, or it has no name. You might not be able to match those IDs to names. The empty value is `None` in Python, `nil` in Ruby, `Optional.empty()` in Java, and `""` in Go.